Claude Fable 5.1 has a base price of $10 per million input tokens and $50 per million output tokens, written as $10 / MTok and $50 / MTok, where MTok stands for one million tokens. An output token thus costs five times as much as an input token. Requests to Claude Fable 5.1 that go through the Batch API are discounted by 50%, and the reduction covers input and output alike.